**Which knobs control how much work Claude puts into a long search task?**

The Claude Cookbook's agentic search harness for the Messages API relies on three, split across two jobs. `effort` and `task_budget` tell Claude how hard to work. `adaptive` thinking tells Claude how to think. The notebook runs these with `claude-sonnet-5-5` as the model under test. Parameters of this kind matter little in short conversations, but they become important once an agent is making 30+ tool calls across hundreds of thousands of tokens, as it does on DeepSearchQA and BrowseComp. If you want to match a published benchmark score exactly, check the model card for the configuration behind that number, such as the effort tier used for BrowseComp.